# Troubleshooting: web fetch fails or never runs

These entries cover the web fetch tool, which retrieves webpages and PDFs in Claude Messages API requests to supported models such as `claude-opus-5-6`.

**The request returns a 400 `invalid_request_error` saying web fetch is not enabled.** An organization admin has switched the tool off on the Capabilities page of the Claude Console. Ask the admin to turn it on. While it is on, that page also lets the admin define allowed or blocked domains.

**Claude answered without fetching anything.** Check whether the prompt refers to a page. An open-ended or general-knowledge question, for instance "What are best practices for REST API design?", gets a direct answer.

**The user named a README or pricing page, but nothing was fetched.** With no URL supplied, Claude has to find the resource first. Enable the web search tool alongside web fetch, or put the URL in the message.

**A `web_fetch_tool_result` carries the code `max_uses_exceeded`.** Claude called the tool directly more often than `max_uses`, the per-turn fetch limit, permits.

**A code execution run ended with an error after several fetches.** The same limit may be the cause. With dynamic filtering (`web_fetch_20260209` or later, on Claude 4.6 and later models and Claude Mythos Preview), Claude filters fetched content using code. Exceeding `max_uses` from code execution ends the run with an error.

**The limit tripped although this request made few fetches.** Turns can be longer than one request. Resuming after `pause_turn`, or sending a last message made up solely of `tool_result` blocks, continues the turn. Earlier fetches in that turn still count, except those that Claude ran from code execution through dynamic filtering.